**Reordering hosts doesn't make a Claude Tag domain entry new**

Shuffling the lists in a domain entry's `match` changes nothing about its identity. In the Claude Tag API, a beta available only to Claude Enterprise organizations, an entry collides with another in its Bundle whenever `match` (`Match` in C# and Go, `request_match` in Rust) and `action` (`Action` in C# and Go) are the same, in whatever order the lists were sent. The refusal has status `409`, identifies the entry already there through `error.details.domain_id`, and uses the code `domain_already_exists`.